**Sorting `session.status_idle` stop reasons in Claude Managed Agents**

`session.status_idle` events in Claude Managed Agents carry a `stop_reason` that falls into one of three groups:

- `requires_action`: the client stays in its event loop.
- A terminal reason: the client breaks.
- `budget_reached`: the client also breaks, although this reason is not terminal.

The last two groups lead to the same loop behavior but differ in meaning, since a session stopped by its budget resumes if the budget is changed or removed.